`max_tokens` and `timeout` are the two settings that avoid the Anthropic TypeScript SDK's long-request `AnthropicError` without streaming. Keeping `max_tokens` at 21,333 or less passes the check on non-streaming Messages requests. Giving `timeout` any value, on the client or on one request, switches the check off altogether. Pick the timeout route only when you can neither stream nor lower `max_tokens`.

```typescript
const client = new Anthropic();

// At the limit: passes the check
await client.messages.create({
  max_tokens: 21333,
  messages: [{ role: "user", content: "Hello, Claude" }],
  model: "claude-opus-5-6"
});
```